**The `/plugin` menu since Claude Code 2.1.268**

`/plugin` is the Claude Code menu for installing, enabling and disabling plugins. Since version 2.1.268, any of those three actions takes effect when the menu is closed, and running `/reload-plugins` afterwards is no longer needed. The VS Code extension's Manage plugins dialog changed in the same release: it applies installs, enables, disables and uninstalls to open sessions without a restart.